**The flow directory as a recovery point**

The flow directory holds the working files of an eval hill-climbing loop on a Claude-powered app. State is written after every round, not at the end, so that a new session can read `_state.json` and the per-round `vN/` directories and continue exactly where an interrupted one stopped. When the proposer/analyzer (the part that suggests changes) runs as its own long-lived session, its artifacts go under the flow directory as well: the traces and scores it was handed, and its rationale for each change. That lets the proposer be reconstructed along with the scores.